Priya's build machines run Ubuntu on a closed network, some x64 and some Arm. She has one laptop with internet access and wants to fetch the Claude installer there and carry it across.

She needs the offline Linux package of Claude Desktop on third-party (3P) and its signature file. The downloading computer must have `curl`, `dpkg-deb` and `gpg` 2.4.1 or later; an Ubuntu 24.04 computer qualifies. She starts in an empty folder and runs:

```bash
arch=x64
url=$(curl -fsS -o /dev/null -w '%{redirect_url}' "https://api.anthropic.com/api/desktop/linux/$arch/offline/latest/redirect")
curl -fo claude-desktop-offline.deb "$url"
curl -fo claude-desktop-offline.deb.asc "$url.asc"
```

The package and its `.asc` signature are now in that folder. For the Arm devices she changes `x64` to `arm64` in the first line and repeats the commands in a second folder, one folder for each kind of device. Checking the signature comes next.